**I'm sketching a small admin tool in Java for our Claude Managed Agents environments. Beyond creating them, which operations can it call, and what arguments do they need?**

Four management calls are available on `client.beta().environments()`. `list()` is called with no arguments, and the other three each take the environment ID:

```java
var environments = client.beta().environments().list();
var env = client.beta().environments().retrieve(environment.id());
client.beta().environments().archive(environment.id());
client.beta().environments().delete(environment.id());
```

`retrieve` fetches one specific environment. `archive` leaves the environment read-only while existing sessions continue. `delete` carries a condition that your tool should account for: it works only if no sessions reference the environment.